# Run log: first round on a recipe assistant

This log is from a hypothetical eval hill-climb, where a Claude-powered app is improved through repeated rounds against a fixed eval. The agreed goal is lower latency, with answer quality as the guardrail metric that must hold.

**Before the loop.** The baseline, a run of the unmodified app, finished, and I ran the report builder to look at it. The full viewer showed Evals and Transcripts and no Summary tab. That is expected: Summary is hidden until there is a second variant to compare, and only `baseline/` exists so far.

**Analyze.** No fix was obvious, so I spawned an analyzer subagent to study the train split. Along with train traces and train scores, I gave it the system prompt as it currently stands (the artifact being iterated on), the scope and off-limits list, and the target. Since this is round 1, the target is the agreed goal plus the guardrail. The analyzer scanned the scores to choose transcripts. It sorted by latency and compared low scorers with high scorers; correlating metrics or hunting for cases stuck flat across rounds would also have been valid. It returned one proposed change with a short rationale citing specific traces, and I saved the rationale to `v1/change.md`.

**Apply.** I made the proposed edit to the system prompt.

**Run.** I launched the eval runner on the modified app.

**Record.** I stored the round's results. The next round repeats the same four stages in the same order, starting again at analyze.